A method in the Zoom Meeting SDK for Unreal may be exposed in only the C++ wrapper, only the Blueprint wrapper, or in each of them, so its availability is worth checking when a call does not line up. Blueprint node signatures also need validating, since nodes may have been renamed or modified. The Zoom plugin in Anthropic's knowledge-work-plugins repository recommends both steps in its Unreal troubleshooting guide, under the heading "Wrapper method mismatch".